A parent resource and its children do not always offer the same removal options in Managed Agents (beta). A session can be archived or deleted, yet a resource attached to that session can only be deleted. A memory store has both choices, while a single memory inside it is `delete`-only. Vaults and their credentials each support the pair, as do environments. Files and Skills, like session resources and memories, have no `archive` method, leaving `delete` as the SDK method to call.

```
client.beta.sessions.resources.delete       # Python, TypeScript
client.beta.memory_stores.memories.delete   # Python, TypeScript
```